The Executive Summary in the structure set by the cim-builder skill (Investment Banking plugin, anthropics/financial-services) opens a Confidential Information Memorandum (CIM) with four elements. A company overview explains what the company does and why it wins. Investment highlights present 5-7 key selling points. A financial summary gives headline revenue, EBITDA, growth and margins. A transaction overview states what is being sold and the indicative timeline.